# How to move off extended thinking in the Claude Messages API

Extended thinking is the deprecated mode selected by `thinking.type` `"enabled"`. Claude thinks against a token budget, which the required `budget_tokens` field supplies. Adaptive thinking (`"adaptive"`) lets Claude determine whether and how much to think, and it is the type to use wherever a model takes both.

**Step 1: Sort your requests by model.**

- Claude Opus 4.6 and Claude Sonnet 4.6 still take `"enabled"` as deprecated, and they take `"adaptive"`. Switch them.
- Claude Mythos Preview also takes both. It thinks adaptively by default and rejects `"disabled"` with a 400 error.
- Claude Opus 4.5 and Claude Haiku 4.5 must stay on `"enabled"` in order to think. They return a 400 error for `"adaptive"`. Their default is off, and `"disabled"` works.

**Step 2: Rewrite the object.** Change the type and drop `budget_tokens`, which belongs to `"enabled"`:

```json
{"thinking": {"type": "adaptive"}}
```

**Step 3: Keep the optional fields you use.** Both types accept `display` and `block_binding`. The second is part of preserved thinking, so keep sending the `thinking-binding-controls-2026-08-01` beta with it.

**Step 4: Don't simply delete the field on 4.x models.** Claude Opus 4.8, Opus 4.7, Opus 4.6 and Sonnet 4.6 do no thinking when `thinking` is missing. Send `"adaptive"` to think, or `"disabled"` to state that thinking is off.

**Step 5: Check model upgrades.** Leftover `"enabled"` requests return a 400 error on Claude Opus 4.8, Opus 4.7 and Sonnet 5. Claude Sonnet 5 defaults to adaptive thinking and accepts `"disabled"`.